A security reviewer has one afternoon to trace how a demo coding agent decides which shell commands it may run, and she needs to know which files to open.

For the archived riv2025-long-horizon-coding-agent-demo repository, she can start at `claude_code.py`. It gets three hooks from `src/security.py`: `bash_security_hook`, `universal_path_security_hook` and `track_read_hook`. That module in turn reads `ALLOWED_BASH_COMMANDS`, the canonical command allowlist, and the `BLOCKED_*_PATTERNS` constants from `src/config.py`, so those two files are the ones to read together.

`claude_code.py` also depends directly on `src/config.py` for all constants. Its other internal dependencies are `src/token_tracker.py` (`TokenTracker`), `src/logging_utils.py` (`LoggingManager`) and `src/session_manager.py` (`get_project_prompts_dir`). The README recommends reviewing the command allowlist against one's own threat model before deploying to an account with real workloads or data.